`more-gohighlevel-tools` is the skill in MakeBox's Conversations & SMS for GoHighLevel plugin that handles what lies outside conversations. It reads or changes any other part of GoHighLevel, and it can show everything MakeBox is able to do there. According to its description, it should be used when no other installed skill fits, and always before the first tool call.